**Claude API: how do I see all of my org's external key configs, and how do I fetch just one?**

Two GET operations in the Claude API's External Keys endpoints cover this. List External Keys returns the external key configs in the caller's organization:

```
GET /v1/organizations/external_keys
```

Get External Key retrieves a single external key config by ID, which goes in the path as `external_key_id`:

```
GET /v1/organizations/external_keys/{external_key_id}
```

Both reads apply to the caller's organization. Choose the list call to see the organization's configs, and the call with an ID when you already know which config you want.